`fetch`, `HttpClient` and `option.WithHTTPClient()` are the TypeScript, C# and Go names for one Anthropic SDK capability: replacing the HTTP client that sends requests. You set the value when creating the SDK client. Python calls the setting `http_client`, Java uses `ClientOptions.builder().httpClient()`, and PHP passes a transporter:

```php
requestOptions: ['transporter' => $httpClient]
```

Here `$httpClient` is your own HTTP client. The Ruby SDK is excluded from this capability; its `Anthropic::Client.new` takes a `proxy` option.